Fixing one typo in the middle of a long system prompt invalidates every cache breakpoint from that character onward in a Claude API request. The size of the edit is irrelevant, and only its position counts. The reason is that prompt caching builds its key from the rendered prompt's exact bytes up to each `cache_control` marker, so a difference at position N reaches all breakpoints at positions >= N. This invariant is called a prefix match.